# Briefing: Maintenance and Failure in build-connector

The build-connector skill, part of Anthropic's Small Business plugin, gives Claude guidance on connecting a business's tools. Much of it concerns who will look after a connection and how anyone will learn that it has broken.

**Selection criteria.** When several approaches would work, the skill applies these priorities:

| Priority | Reason given |
|---|---|
| Fewest moving parts | Any component can break while nobody is monitoring it |
| Nothing to maintain | The owner cannot debug it and will not pay someone to |
| Fails loudly | "Silent failure is worse than no connector" |
| Read-only where possible | Access is narrower and consequences are smaller |
| No per-task cost | The exception is a cost the owner has agreed to |

**Hand-built API code is excluded.** Claude is told not to write a connector directly against a tool's REST API, however clean and well documented. The business would inherit the token plumbing, the rate limits and the vendor's silent changes, with nobody to maintain the code. Zapier is the build path when the Claude connector directory offers nothing.

**Scheduled exports need an alarm.** When a system delivers a file on a schedule and the file stops arriving, nothing raises an error, and the data goes stale. The skill's remedy is a built-in check that speaks up loudly when no file has come for longer than the expected interval.

**Screen-level workarounds are expected to break.** This last-resort automation depends on the vendor's interface, which changes without warning. The skill permits it only if no other route to the data exists, the need justifies the upkeep, and the owner knows that it will break and about how often.